Nine tools whose names share the prefix `widgets-` and the suffix `-claude` are listed for one weather plugin in the Claude marketplace: `widgets-search-claude`, `widgets-current-claude`, `widgets-minutecast-claude`, `widgets-hourly-claude`, `widgets-todayTonightForecast-claude`, `widgets-daily-claude`, `widgets-historical-claude`, `widgets-map-claude` and `widgets-gov-alert-map-claude`. They are the tool set of AccuWeather®, a plugin that can be added to Claude and that its listing presents for hyper-local forecasts and alerts.